**`set_model` control request in Claude Code headless and SDK sessions**

`set_model` is a control request that changes the model used by a Claude Code session. For headless and SDK sessions, version 2.1.212 (July 17, 2026) changed its timing so that it was applied mid-turn. The next model round-trip used the newly selected model, where previously the switch had waited until the next turn began.